AWS credentials for a Zoom Scribe batch job are supplied separately for the S3 audio location and for the S3 transcript location in the partner-built Zoom plugin's submit example. Each set consists of an `access_key_id`, a `secret_access_key` and a `session_token`. In the request body, `input` (the audio side) and `output` (the transcript side) each wrap their set in a structure named `auth`, under the key `aws`:

```json
"auth": {"aws": {"access_key_id": "...", "secret_access_key": "...", "session_token": "..."}}
```